**Five mistaken assumptions about the `multiagent` block**

Each item concerns Claude Managed Agents (beta, header `managed-agents-2026-04-01`) and the `multiagent_20261001` type. On Amazon Bedrock, the block takes only the `coordinator` type, and advisor models are unavailable.

**"One list of agents serves delegation and workflows."** There are two lists of previously created agents, `subagents.predefined_agents` and `workflows.predefined_agents`. Both begin empty, and nothing is copied from one to the other. They do share entry forms and rules.

**"Empty lists mean the agent works alone."** Inline agents are on by default under both settings. These are unsaved agents that the session's agent, or a workflow (a background program that runs many agents), defines while handing out work. They use the model, tools, MCP servers, and skills of the session's agent, and a workflow writes each one's system prompt. `subagents.inline_agents` and `workflows.inline_agents` control them.

**"Leaving out `version` always tracks the newest release."** An entry such as `{"type": "agent", "id": agent.id}`, or its shorthand `agent.id` as a plain string, resolves to the latest version at a specific moment: when the listing agent is created, or when an update sends the list. It stays pinned there. To choose the version yourself, write `{"type": "agent", "id": agent.id, "version": agent.version}`.

**"The advisor is another list entry."** It is a separate setting in the `multiagent` block, written `"advisor": {"type": "enabled", "model": "<model id>"}`. It gives the primary thread, the session-level event stream, a model to consult in the middle of a turn.

**"A subagent forgets its task after reporting."** Its thread is persistent. A follow-up message from the session's agent reaches a subagent that retains all of its previous turns.